The Claude Code Migration Kit's deny list, kept in `templates/settings.json`, enforces the commands banned inside agent loops "by configuration, not by asking nicely." The list is a template rather than a finished file: users substitute the build and test commands of their own migration target. The rules are also tied to phases of the migration. For phases in which the human, or the build daemon that re-runs tests, needs the commands back, users remove or adjust them.